**Runbook: joiners, movers and leavers through the Claude Admin API**

Every step below changes who has access to a Claude Console organization, so each one counts as a sensitive action. That term covers Admin API requests able to alter access, weaken the organization's protections, or move its data. By default they must be sent with an access token carrying the `org:admin` scope. The token expires quickly, so a leaked copy does limited harm.

All paths are relative to `https://api.anthropic.com/v1/organizations`.

*When someone joins*

1. Send the invitation with `POST /invites`.
2. Place the person in a workspace with `POST /workspaces/{workspace_id}/members`.

*When someone changes jobs*

1. Update the organization role with `POST /users/{user_id}`.
2. Update the role inside a workspace with `POST /workspaces/{workspace_id}/members/{user_id}`.
3. Take the person out of a workspace they no longer use with `DELETE /workspaces/{workspace_id}/members/{user_id}`.
4. If the new job needs an API key enabled, use `POST /api_keys/{api_key_id}/enable`. Sending `"status": "active"` to `POST /api_keys/{api_key_id}` is the other way to enable it, and the same token requirement applies.

*When someone leaves*

1. Check whether the person is the only admin. If so, make another member an admin before going further.
2. Remove the member with `DELETE /users/{user_id}`.

Skipping the first leaver step produces a 400 response whose `error.details.error_code` is `cannot_remove_last_rbac_role`, which means the request would have left the organization with no admin. Promote someone else, then repeat the removal. Steps that invite, promote, change or remove an admin also need a credential that is allowed to manage admins, which not every `org:admin` token is.